Picking a role for the Security posture page in claude.ai starts with the most powerful action the member needs. If that action is turning the page off and on, only **Owner**, **Primary owner**, or a custom role with **Owner access** will do. For attesting or clearing an attestation, the custom role setting **Can manage** is enough. A member who just needs to see the page fits **Can view**, which allows no attesting, clearing, or switching. Anything granted through a custom role requires the **Custom** role type on the Members page.